**Q: Can a risk in a claude-for-legal feature risk assessment just say "data breach, High"?**

It can't. The `feature-risk-assessment` skill in the `product-legal` plugin of Anthropic's claude-for-legal repository requires each scenario to be specific about what would have to happen for things to go wrong. In place of "data breach", it offers this model: "the recommendation algo surfaces a user's sensitive category interest to someone who shouldn't see it because X."

Likelihood and severity are each rated Low / Medium / High, and each rating needs a stated reason, since the skill rejects a "vibes rating". Its likelihood example is "Low — would require both X and Y to fail simultaneously." For severity it contrasts "High — regulatory fine + class action exposure + press" with "Low — one angry tweet, no actual harm."